Photographers ask a camera maker's help bot about menus and lenses all day, and every question travels with the same 100,000-token product manual. On Claude Sonnet 5.6, whose base input price is $2 per million tokens (MTok), that repeated text costs $0.20 per question.

Prompt caching addresses this. Content is written to a cache and then read back on later requests, and each step has its own price on Claude Sonnet 5.6:

| Step | Price | For this manual |
| :-- | :-- | :-- |
| 5-minute cache write | $2.50 / MTok | $0.25 |
| 1-hour cache write | $4 / MTok | $0.40 |
| Cache read | $0.10 / MTok | $0.01 |

Both writes cost more than plain input, while a read costs 5% of the base input price. That 5% is the rate for Claude Sonnet 5.6. Cache read prices differ by model, so the developer should not reuse it blindly.